The full settings of a single memory tool in Claude Managed Agents on Amazon Bedrock, with all defaults already filled in, come down to four fields. The tool's identifier appears in `name` and is repeated in `type`, so the two always match. A boolean called `enabled` sits alongside them, and `permission_policy` holds the permission policy for tool execution. The object that carries these four fields is `BetaManagedAgentsMemoryToolConfig`.